**Two engineers plan a long simulation job on the Claude API**

*Priya:* The job asks `claude-opus-5-6` to run a simulation with the code execution tool, the sandbox where Claude runs Bash and edits files. What if the turn runs long?

*Marco:* The response may end with the stop reason `pause_turn`. That means the API paused the turn. We send the response back unchanged in a new request, and Claude continues.

*Priya:* Only the response?

*Marco:* Plus the ID from its `container` object, passed in the top-level `container` parameter. If we omit it, the follow-up runs in a new container and the files from earlier in the turn are lost.

*Priya:* So it's the same mechanism as ordinary reuse.

*Marco:* Yes. Supplying an earlier container ID keeps created files available across requests. With `code_execution_20260120` or a later version plus programmatic tool calling, Python interpreter state carries over too. Claude Haiku 4.5 is the exception, since it has neither feature.

*Priya:* Is a pause the same as a timeout?

*Marco:* No. A single tool call that runs past the maximum execution time returns the error code `execution_time_exceeded`. Programmatic tool calling adds a 90-second wall-clock limit on each REPL cell. Two other codes can also show up on either sub-tool, bash or text editor: `too_many_requests` when we exceed the tool usage rate limit, and `unavailable` when the tool is temporarily down.

*Priya:* One more. We have several workspaces. What does the container belong to?

*Marco:* The workspace of the request. Containers are scoped the same way as the Files API, so I'll log the workspace next to each container ID.